**Closing out jobs after an unexpected stop**

A furniture workshop's assistant asks Claude to run a slow cut-list optimizer and saves each chat for the next morning. One evening a request fails mid-job, and the developer wonders where the "this job was stopped" note belongs.

In Anthropic's Python tutorial loop for async tools on the Claude Messages API, a stop after an error, or after a response that stopped early (such as `max_tokens`), leaves no response stored after the last tool results. The cleanup function `end_running_calls` gives each running call a result with `"status": "failed"` and passes these to the `add_results` helper. Because nothing from Claude follows the last results message, the helper merges them into it. If that message holds the call's running result, the `failed` result replaces it.

```python
try:
    run_loop()
finally:
    end_running_calls()
```

Cleanup sends no request. The results matter when the workshop sends the saved `messages` again.